**Q: After seeing Claude get a few things wrong, I got curious. Where can I read about how the technology works and what Anthropic is doing about reliability?**

Visit https://www.anthropic.com/research. Anthropic recommends that page for learning more about how its technology works and about its research on developing safer, steerable, and more reliable models. It is relevant to the mistakes you noticed, since Claude's occasional incorrect or misleading responses, known as "hallucinating" information, are a byproduct of some current limitations of frontier Generative AI models. To share your own thoughts or suggestions with Anthropic, the address is feedback@anthropic.com.